`Message`, in `com.anthropic.models.messages`, is the type that `client.messages().create(params)` returns in the Anthropic Java SDK, where `client` is an `AnthropicClient` and `params` is a built `MessageCreateParams`. The reply text from the Claude API sits inside the message's content blocks. A stream over `content()` reaches it, with `flatMap` extracting the text blocks and `text()` yielding each string.

```java
import com.anthropic.models.messages.Message;

Message response = client.messages().create(params);
response.content().stream()
    .flatMap(block -> block.text().stream())
    .forEach(textBlock -> System.out.println(textBlock.text()));
```